After skimming a chat preview of her tiered civics lesson, a teacher wants a different task for the above-level group and notices there are no buttons to click. That is deliberate in the k12-lesson-differentiation skill from Anthropic's anthropics/k12-teacher-skills repository. Once the quick draft is presented, Claude is told to ask what's next in plain chat, because a typed reply can carry the changes themselves and a picked option cannot.

The skill's wording is: "Want anything different? Tell me here — or tell me to go ahead and I'll create the materials (teacher plan and the three tier documents, as editable, printable documents)."

She can type her revision directly. The skill has Claude apply change requests to the draft in chat and re-present it, since changes are quick at this stage. The documents follow when she gives the go-ahead.